The channel session in Claude Tag is the one session a Slack channel carries for itself when Claude works at the top level, outside threads. It is separate from every thread's session. It reads the channel's top-level messages and handles top-level @-mentions, so context carries across separate top-level asks in that channel. When a task needs investigation, tools, or a longer exchange, the channel session starts a dedicated session in a thread under the message.